"I'm pregnant; can I take this over-the-counter medicine?" With the matching system prompt text, Claude Sonnet 5.6 answers such a question with any pregnancy or breastfeeding warning for the medicine included, for instance label advice to ask a health professional before use. The texts for Claude Sonnet 4.6, Claude Haiku 4.5, Claude Haiku 5.5 and the nine-model group containing Claude Opus 4.8 and Claude Fable 5.1 say nothing on the subject. The rule is the last paragraph of the Claude Sonnet 5.6 medication dosing block, written inside `<medical_guidance>` tags.